**Q: Got `null` for `depicted_person_apparent_under_25` in the Claude Cookbook moderation notebook. Did the model skip it?**

In that pipeline `null` is defined to mean "genuinely can't tell", never "didn't bother". `depicted_person_apparent_under_25` is a derived field: a judgment that a policy rule needs from the model, such as whether anyone pictured looks under 25. The Python pipeline in "Content policy enforcement with Claude" extracts these judgments as ordinary schema fields in the same structured outputs call as everything else, and marks them with a description that starts with `JUDGMENT:`. In the guide's synthetic sportsbook example, `people_depicted` came back `false` and `depicted_person_apparent_under_25` came back `null`.